Running tasks on Runpod pods, serverless, templates or volumes with `runpodctl` and `flash` is the job of one plugin in the Claude marketplace. According to its listing, those four kinds of task are in scope, and those two tools are how they get run. It appears in the marketplace under the name Runpod.